**Q: Every time my Claude Code skill runs its own script, I have to approve it. Any way to skip the permission prompt for just that script?**

Yes. Write the script's path with the same variable in both the `allowed-tools` frontmatter rule and the body of `SKILL.md`. Claude Code substitutes `${CLAUDE_SKILL_DIR}`, the folder containing `SKILL.md`, in both spots, so the rule matches the exact command the body tells Claude to run.

```yaml
---
name: render-chart
description: Render a chart from a CSV file
allowed-tools: Bash("${CLAUDE_SKILL_DIR}/scripts/render.sh" *)
---

Run `"${CLAUDE_SKILL_DIR}/scripts/render.sh" <csv-file>` to render the chart.
```

Installed at `~/.claude/skills/render-chart/`, both occurrences expand to that directory, and the bundled `render.sh` runs without a permission prompt.